A QA engineer joining work on Anthropic's TypeScript SDK has two questions before running anything: where a new test for the Bedrock client should go, and whether the end-to-end tool tests will call the live service from her laptop.

The CLAUDE.md of anthropics/anthropic-sdk-typescript covers both. Tests for a platform package live in `packages/<name>-sdk/tests/`. The platform clients are `aws`, `bedrock`, `foundry`, `google-cloud` and `vertex`, so hers belongs in `packages/bedrock-sdk/tests/`.

The tool-runner end-to-end tests replay recorded fixtures. Specifically, they use decompressed `nock` fixtures stored in `tests/lib/tools/nockFixtures/`. They reach the real API only when `NOCK_RECORD=true` re-records those fixtures. As long as she leaves that setting off, these tests play back what is already on disk; she turns it on only when she intends to record fresh fixtures against the real API.